# Service accounts in the Claude API: identity without authorization

A service account in the Claude API is a named non-human identity that belongs to the caller's organization. It is a pure identity, consisting of a name plus an organization. Authorization does not live on the account itself. It lives on whatever references the account, which means federation rules, the workload identity federation (WIF) rules that target a service account.

## Retiring an identity

The Archive Service Account endpoint retires one of these identities:

```
POST /v1/organizations/service_accounts/{service_account_id}/archive
```

The path has one parameter, `service_account_id`, a string that holds the ID of the service account to archive.

## Federation rules come first

A federation rule is called live when it has not been archived. While even one live rule still targets the service account, the Claude API refuses the archive request and answers with HTTP 400. Each such rule can be cleared in one of two ways:

1. Archive the rule.
2. Change the rule's target to another service account.

Consider an organization with a service account named `ci-deploy-bot` and two live federation rules that target it. An administrator archives the first rule and calls the archive endpoint. The call still fails with 400, because the second rule remains live and still targets `ci-deploy-bot`. After the administrator changes the second rule's target to a different service account, no live rule targets `ci-deploy-bot` any longer, and that cause of rejection is gone.

Issuer archival in the Claude API behaves the same way with respect to live federation rules: the archive request is rejected with HTTP 400 for as long as a non-archived rule stands in the way.